**Q:** Where on disk did the Claude Science desktop app put my work? I vaguely remember changing the location once.

**A:** By default, the standalone Claude Science app keeps work in a folder called `.claude-science` in your home folder. If you chose another location, the app shows it in Settings > Storage > Data location. A location chosen in Settings is also recorded in `.claude-science/config.toml`, on the line that starts with:

```
data_dir =
```

When you've switched locations, `.claude-science` may still have its own **orgs** folder holding earlier projects. The **orgs** folder is what you select at claude.ai/move-claude-science, so add your work to Claude from both locations, one at a time. Don't delete either folder, since it may be the only copy.